**Finding the content most worth caching**

Prompt caching reuses Claude's work only when content repeats exactly, so the best candidates are the pieces of a request that stay put. In an application calling Claude on Amazon Bedrock, the system prompt and the list of tool definitions seldom differ from one request to the next. That stability makes them the most frequent and most rewarding places to cache. Both accept the same marker that user messages do: a cache point, written `{"cachePoint": {"type": "default"}}`.